# Self-test: four situations with the Anthropic Python SDK

Work out an answer to each situation before reading the solution under it.

**1.** An async application needs a customized HTTP client. A teammate proposes passing a raw `httpx2.AsyncClient` as `http_client`. What should replace it?

*Solution.* `DefaultAsyncHttpxClient`. It preserves the SDK's default configuration, such as timeouts and connection limits. The synchronous counterpart is `DefaultHttpxClient`, which takes the place of a raw `httpx2.Client`. (`httpx2` is the `httpx` fork that the SDK uses to send requests.)

**2.** Most requests are fine with the existing client, but one needs a different HTTP client. Which method applies?

*Solution.* `with_options()`, which customizes the client per request:

```python
client.with_options(http_client=DefaultHttpxClient(...))
```

**3.** A test suite uses `pytest-httpx`, which patches `httpx` and so misses SDK requests by default. The fix is `httpx2.alias_httpx()`, which makes `import httpx` resolve to `httpx2`. The call sits in `conftest.py`, yet the mocks still miss. Why?

*Solution.* The call has to come before anything imports `httpx`, and the `pytest-httpx` plugin imports it before `conftest.py` runs. The `respx` plugin behaves the same way. Move the call into a module of your own, then load it first with `python -m pytest -p <module>`.

**4.** A developer notices a value in a response that matches no documented field. How can code reach it?

*Solution.* As an extra field on the Pydantic response model, for example `response.unknown_prop`. The full set of extra fields is available as a dict in `response.model_extra`.